Finding that Claude.ai users who iterate also question Claude's reasoning more often does not prove that iterating produces the questioning. Both could stem from something shared, such as how complex the task is or what the user prefers. Anthropic stated this caveat in February 2026 for the AI Fluency Index, describing the relationships it identified as correlational and saying it did not know the cause.